**Q: I just joined a company that I'm told uses self-hosted Claude Managed Agents. Do I have to file my own request with Anthropic?**

A: That depends on your organization. If you belong to a Claude Console organization that already has access, sign in to the Claude Console at https://platform.claude.com and switch to that organization. Check which organization is selected, since the one that has access is the one you need to be in. If you don't belong to an organization with access, the route is a request: self-hosted Claude Managed Agents is available by contacting your Anthropic account team.